Each morning a scheduled script, written by a platform engineer at a retailer, refreshes a Claude usage dashboard. It contains a helper function that guesses which day is the latest one with numbers.

That helper is unnecessary with the Claude API's Get Activity Summaries endpoint. The `ending_date` parameter is optional. When it is omitted, it defaults to the most recent available day + 1, so the last entry covers the most recent available day:

```
GET /v1/organizations/analytics/summaries?starting_date=2026-02-01
```

If the engineer does set `ending_date`, it is a UTC date in YYYY-MM-DD format, it is exclusive, and it can be at most today. The range from `starting_date` to `ending_date` may span at most 366 days. Access requires a Claude Enterprise plan and an API key with the `read:analytics` scope.